**Zoom Rooms endpoints under Zoom Phone**

The Zoom Rooms table in the Zoom Phone part of `granular-scopes.md`, the granular OAuth scopes reference of the partner-built Zoom plugin for Claude, lists only suffixed scopes. Every endpoint in it, from "Add a Zoom Room to a Zoom Phone" to "List Zoom Rooms under Zoom Phone license", appears with an `:admin` scope and a `:master` scope. None of them has an unsuffixed scope. An example pair is:

```
phone:write:room:admin
phone:write:room:master
```